Hana has inherited her property management firm's voice assistants from a colleague who left. Her to-do list includes adding step-by-step routines, replacing an old server connection and removing a phone line that the firm no longer uses. She wants to know which of these jobs Claude has tools for.

The ElevenLabs plugin for Claude, which links Claude to an ElevenLabs workspace for work with ElevenAgents, lists tools in all three areas. For procedures, its Claude marketplace page shows `agents_create_procedure` and `agents_compile_procedures`. For MCP (Model Context Protocol) servers, it shows a matching pair, `agents_create_mcp_server` and `agents_delete_mcp_server`. For phone numbers, it shows `agents_delete_phone_number`.

By name, these match Hana's list: creating and compiling procedures, deleting one MCP server and creating another, and deleting the unused number. Signing in with ElevenLabs comes first.